**A conversation between two operators: one forward proxy, two Helm releases**

Two operators were routing Claude Enterprise MCP tunnels through the company's HTTP forward proxy, at 10.20.0.15 on port 3128. One release was new and the other was already running. Both used the Helm chart's egress policy.

**Ines:** Does every install need a `networkPolicy` block in `values.yaml`?

**Tomas:** No, leave it out unless you use the chart's egress policy. We use it, so the forward proxy has to be allowed there.

**Ines:** For the new release I gave `anthropic` the proxy's IP range and port:

```yaml
networkPolicy:
  egress:
    enabled: true
    anthropic: {port: 3128, cidrs: [10.20.0.15/32]}
    mcpServers:
      - {labels: {app: docs-mcp}, namespace: docs, port: 8080}
```

Can the running release take the same `anthropic` value?

**Tomas:** Not yet. Changing it can cut the old pods' connections. Keep `anthropic` as it is until a second egress policy change, and list the proxy among the `mcpServers` entries:

```yaml
mcpServers:
  - {cidr: 10.20.0.15/32, port: 3128}
```

**Ines:** That release has an MCP server in its own namespace and no `mcpServers` entries so far.

**Tomas:** Then add that server to the list too. The first entry ends the default rule that allows pods in the release's namespace.

**Ines:** The proxy also asks for credentials. Should they go into the `HTTPS_PROXY` address under `setup.extraEnv` and `tunnel.client.extraEnv`?

**Tomas:** Keep them out, because that address is stored in the pod spec and in the Helm history. A proxy rule that lets the stack through without credentials is the preferred approach.